A systems programmer is adding code to the Anthropic SDK for Rust that reads a settings file and parses its contents. In a quick script he would assume the file is fine and let the program crash otherwise. The rules for hand-written code in REVIEW.md, in Anthropic's anthropic-sdk-rust repository, report that shortcut as Important.

They flag `unwrap`, `expect`, indexing or `panic!` on what the API, the network, a file or the environment gives. His file contents are covered, and so would be a value taken from the environment.

A second rule concerns how he parses the text. JSON from outside the program that is read with `serde_json::from_*` into a `Value` or into a caller's type is reported where the SDK's own `crate::wire` module has the reader. He checks `crate::wire` first and uses its reader if one exists.